Hana, a release manager, ran `claude rm` on a Claude Code background session and got `files that weren't checked against a repository`. She has copied out what she needs and wants the leftover worktree directory cleared.

One route works in every setup: remove the directory by hand, then repeat the command.

```bash
claude rm <id>
```

Agent view (`claude agents`, research preview) offers an alternative that depends on her hooks. With no `WorktreeCreate` hook managing the directory, pressing `Ctrl+X` twice on the session's row discards the files. If a `WorktreeCreate` hook manages it and she also has a `WorktreeRemove` hook, the same keys try to remove the directory with that hook. When `WorktreeCreate` manages the directory and no `WorktreeRemove` hook exists, manual removal followed by `claude rm <id>` is her only option.